A hosting company's systems administrator, Dele, runs a content management system for customers who switch on all sorts of optional features. After an audit closed off unused code in a fresh install, he asks whether those customized sites are covered too. The audit was the Default Attack Surface Reduction stage of the attack-surface-analysis skill in the Claude Security plugin for Claude Code, and its stated limit answers him: the method covers the default configuration's attack surface only. It looks for code that a default install exposes without using, and it gates that code, putting it out of an attacker's reach. The skill itself warns that non-default but insecure configurations "are also routinely exploited" and that gating the default attack surface does not address those. Dele should not read the stage's results as covering what his customers have changed.